**Local MCP servers in `org-plugins/` run as the user**

A local MCP server in a plugin from `org-plugins/`, the organization plugins directory of Claude Desktop on 3P, runs as the user. It should keep its caches and logs outside that directory, such as in the user's home folder. A server bundled in a `.mcpb` or `.dxt` file (a desktop extension) has a further limit: it loses what it saves in its own folder, because Claude Desktop unpacks the file again after each launch.